Individual user instructions are the instructions that each Claude user sets for their own conversations. On Team and Enterprise plans, they keep working after an owner adds organization instructions, which apply to everyone in chat, Claude Cowork, and Claude Code. The organization level wins where the two directly contradict each other, but the individual instructions still apply to anything that the organization instructions don't address.